"Resource activities" in the Claude Platform Compliance API are user-driven actions that create or modify resource data. Anthropic's March 30, 2026 announcement gives creating a file, downloading a file and deleting a skill as examples. The category covers actions that may affect data or allow resources to access sensitive information, and it excludes direct interactions with the model.